**Does `limit=1000` cap my Claude Academy results at 1,000?**

*Our Claude Enterprise org has far more course records than that. I've been planning to write my own paging loop because I thought `limit` cut off the results.*

You can skip the loop in the Python SDK. When you iterate over the result of the Admin API's Claude Academy enrollments list call, the SDK automatically fetches more pages as needed:

```python
client = anthropic.Anthropic()

enrollments = client.organization.academy.enrollments.list(
    order_by="updated_at", order="asc", limit=1000
)

for enrollment in enrollments:
    print(enrollment.course_id)
```

Here `limit` sets the page size, not the total number of enrollments returned. With `limit=1000`, the `for` loop continues past the first 1,000 records onto later pages.